`extra_usage_spend_limit_increase_request_denied` is the activity type that the Claude Compliance API uses when a usage credit spend limit increase request is denied. It has an optional `requester_user_id` and an optional `spend_limit_increase_request_id`, the latter being the tagged ID of the request that was denied. Its counterpart, `extra_usage_spend_limit_increase_request_approved`, also defines `amount` and `spend_limit_id`, but the denied activity has neither of those two fields.